A research lab's technical lead is writing a list of what his group needs help with this semester. A student wants audio and pictures handled on a laptop's local AI, a postdoc needs a language model running on the lab's AMD accelerators, someone wants more requests served per second, and a slow training step needs explaining. He asks whether one tool touches all of these.

The AMD Skills plugin in the Claude marketplace covers four kinds of task that line up with his list. It routes image and audio through local AI on Ryzen AI. It serves large language models (LLMs) on AMD Instinct GPUs with vLLM. It optimizes inference throughput with Hyperloom. It analyzes the performance of GPU kernels and PyTorch traces. All four come as AMD's verified Agent Skills in one plugin, found at claude.com/marketplace/plugins/amd-skills.